The **Risk detection** page in the console of self-hosted Claude Managed Agents leads from a reported risk to its details. After a check has reviewed recent agent sessions, select a risk and then select a session. The console shows three things: the finding, the evidence, and a recommended fix.